**Is the footer PR badge in Claude Code GitHub-only? We're on GitLab.**

GitLab is covered in Claude Code v2.1.234 or later, with an authenticated `glab` CLI. On a branch with an open merge request, the footer slot that would hold the GitHub PR link shows a clickable `MR !N` badge. Its underline is green when GitLab reports the merge request as mergeable, gray for a draft, and yellow for any other open state.

The badge refreshes once a `git push` succeeds in the session, or a `glab mr` command that changes the merge request, such as `glab mr create` or `glab mr merge`. Merging or closing the merge request removes it.